Halfway through a slow database migration, Sofia realizes it points at the wrong schema. She started it from an interactive Claude Code terminal session that she had configured so Claude sits and waits for results. The migration is an MCP task, a long Model Context Protocol tool call run by the MCP server, and Claude waits for it when `CLAUDE_CODE_MCP_AUTO_BACKGROUND_MS` is `0` or `CLAUDE_CODE_DISABLE_MCP_TASK_BACKGROUND` is `1`.

Pressing `Esc` while Claude is waiting ends the call, and Claude Code then asks the server to cancel the task. The same thing happens without any keypress when the wait reaches the wall-clock limit or the idle timeout, the tool call time limits that cover the entire task while Claude waits. A correct but slow job can therefore also be ended this way if it runs into one of those limits.